**Docker Compose in a Claude Code cloud session: possible?**

Yes. Docker is available in Claude Code cloud sessions for running containerized services. Ask Claude to start your project's services, and have it run:

```bash
docker compose up
```

Whether the images can be pulled depends on the cloud environment, which is the configuration that each cloud session runs in. Image pulls follow that environment's network access level, so the registry hosting your images must be reachable under the level you chose. The default allowlist, the set of domains that sessions reach under the **Limited** level, includes Docker Hub and other common registries. If a pull fails, the environment's access level is worth checking.